**Questions and answers about CiteLLM by Superdocs**

*What kind of product is CiteLLM?*
It is a plugin. Its entry sits among the plugins in the Claude marketplace on claude.com.

*Did Anthropic build it?*
The entry reads "Made by Superdocs," which makes Superdocs the developer. Anthropic's part shows up in a label on the entry, which marks the plugin as "Anthropic verified."

*Which documents does it answer from?*
PDFs. The marketplace description says the answers come from "your PDFs," meaning the files that belong to the person using the plugin.

*How precise are the citations?*
A citation is a reference that links an answer to its supporting text. The description of CiteLLM states that answers are "cited to the exact passage" of the document.

*How are the results shown?*
The listing says they are "highlighted in an interactive viewer."

*What need does the description match?*
It matches the case of a person who has a question about a PDF and wants to see which passage the answer rests on. By its marketplace description, the Superdocs plugin supplies the answer, the passage-level citation and the highlighting in a viewer.